Nothing comes back after a podcast studio's agent asks to publish an episode's show notes through a tool the team wrote. The producer refreshes the page, and the developer begins adding print statements to the publishing function, which never run.

Before debugging that function, look at the session. In Claude Managed Agents (beta) on a self-hosted sandbox, a custom tool call that never returns is diagnosed from the session's state. Check whether the session is `idle` with the stop reason `requires_action`. If it is, ask two questions:

1. Is the call waiting for your tool confirmation?
2. Does any worker or client serve that tool?

One of those explains a stuck custom tool call. The same status has a separate cause when it appears shortly after a worker claims the session, with no error event: the worker failed the work item because it could not mount a memory store.